**Checklist: before Claude eval results leave your machine**

Use this list once an eval of a Claude-powered application has finished running and before any figure appears in a chat message, in `metrics.md` or in `report.html`. An eval here means a set of inputs, a runner that sends each input through the app, and a grader. Each graded case becomes one row of metrics.

1. **Is every metric present on every row?** Check all rows. An empty `usage` is almost never a real measurement.
2. **Is every value plausible?** A `cost_usd` of `$0.00` or a `latency_s` of `0.0` should be read as a defect in the runner rather than as a cheap or fast result. Three causes are typical: a mismatched field name, a lookup that failed silently, or a default value that papered over an exception.
3. **Does each column vary?** A metric with one flat value across all cases deserves the same suspicion as a zero, and the same three causes are the places to look.
4. **Did an LLM grade these outputs?** If so, confirm that the person depending on the eval looked at graded examples before the rubric was locked in. That review is the guard against trusting a model judge too much, and it is always required.
5. **Did item 1, 2 or 3 fail?** Stop and do not present the numbers. A zero in a column that should never be zero is a bug to fix, so the output stays unshown until the runner is corrected.